An organization's compliance configuration can prevent Claude Tag from storing anything new. When that is what blocks a request to the beta Claude Tag API, the response has status 403 and names the cause with a dedicated code. That code is `compliance_configuration_restricted`, and the error's details are typed `BetaComplianceConfigurationRestrictedErrorDetails`.